The Claude API, Anthropic's first-party API at `https://api.anthropic.com`, is one way to access Claude, and cloud platforms are the other. Four criteria guide the choice between them: the developer's infrastructure, feature availability, compliance requirements and pricing preferences. Authentication follows the choice, since code that uses Claude on a cloud platform relies on that platform's own credentials.